Amara, a freelance illustrator, has two complaints. A Claude output she received contains material she believes is against the law where she lives. Separately, a shared Claude conversation appears to misuse her studio's trademarked name. She was about to put both in one message.

They take different routes. Anyone who believes that content in Claude outputs or in shared Claude content violates Anthropic's usage policies or local laws, and should be removed or restricted, can report it through Anthropic's reporting form. The form accepts all content types, so Amara's first complaint goes there. Copyright and trademark disputes are the exception: Anthropic has separate instructions for them, and the complaint about her studio's name should follow those. Both the form and the copyright and trademark instructions are linked from the Claude Help Center.